The zero data retention (ZDR) eligibility of structured outputs is "qualified". Structured outputs is the Claude Platform feature in which a developer sends a JSON schema and Claude's response follows it. Under these terms, the developer's prompts are not stored, and neither are Claude's outputs. The JSON schema is the one exception: it is cached for up to 24 hours since last use. Restrictions also apply to Covered Models.